Tagging a stock-photo agency's caption backlog takes about three hours, and the job fetches one Claude credential at the start and holds it throughout. Partway in, the calls stop authenticating.

In Claude Platform OAuth (beta), the access token of a `billing:attribution` connection, the link that bills a customer's Claude organization, lasts up to 1 hour. The token response states the time left in `expires_in`, in seconds and never above `3600`, and its `token_type` is `Bearer`. A three-hour job has to refresh along the way, which requires a refresh token from a customer-approved `offline_access` scope. While logging those responses, the developer will see `scope` set to `workspace:inference`. That is the value on both the `authorization_code` and `refresh_token` grants, whichever scope the app asked for.